Building next year's budget, a finance analyst named Hiro added a spreadsheet column headed "tokens included per person" for the 80 Claude seats his company buys. He planned to flag employees who went over their share and treat only the excess as a cost.

That column should be deleted. On the current usage-based Claude Enterprise plan, a seat carries no individual token allowance. The seat fee covers platform access, and all usage across the organization is billed together at API rates, no matter who consumed it. A designer who barely opens Claude has no unused share to give away, and a developer working in Claude Code all day has no included quota to exceed. Hiro's budget needs two lines instead: the fixed seat fee, and one organization-wide figure for usage charges based on what the whole team actually consumes.